When a talking-head UGC (user-generated-content style) segment reuses the image the user already supplied, unedited, there is no new render for anyone to check. The QuickDesign skill, hosted in anthropics/claude-plugins-community, drops Gate 2 (visual approval of a Nano Banana edit ahead of Seedance reference-to-video) in that case and keeps Gate 1, the pre-generation plan summary. It adds a condition: "no banana edit" must appear in the plan summary as a decision the user can see, not as a silent default.